**Create a Telemetry Destination and List Telemetry Destinations (Claude API)**

Create a Telemetry Destination registers an OpenTelemetry destination for the organization. List Telemetry Destinations returns the organization's destinations, newest first, and can optionally be narrowed to only those destinations that cover given workspaces. The two Claude API endpoints share a path and differ by HTTP method.

```
POST /v1/organizations/telemetry_destinations
GET /v1/organizations/telemetry_destinations
```